**We run Claude through a third-party cloud, and repeated calls drift a little. My lead blames the cloud and wants to migrate to Anthropic directly to fix it. Will that work?**

That migration won't remove the drift. What you are seeing is non-determinism, meaning that identical inputs might produce different outputs from one API call to the next. It applies to Anthropic's first-party inference service just as it applies to inference through third-party cloud providers, so moving in either direction leaves it in place. Setting temperature, the parameter that controls the randomness of a model's predictions, to 0 doesn't eliminate it on either side. Wherever Claude is served, design your application to tolerate some variation between responses to the same request.